Partner skills are professionally built skills for Claude that are featured in the Skills Directory and come from partners such as Notion, Figma, and Atlassian, among others. Skills are folders of instructions, scripts, and resources for specialized tasks. Each partner skill is designed to work with that partner's MCP (Model Context Protocol) connector, which links Claude to the external service, enabling integrated workflows.